**My tool-use response ends early. What do I change?**

Check the response's `stop_reason` field, which reports why the Claude Messages API stopped generating. If Claude's output during tool use was cut short by the request's output limit, that field holds `max_tokens`, named after the request parameter that sets the limit. The fix is to increase that parameter and resend the request, which gives Claude more room for its response than the first attempt allowed.